**`NewToolRunner` argument order and `runner.All` in Go**

`NewToolRunner`, reached through `client.Beta.Messages`, expects a `[]anthropic.BetaTool` slice first and `anthropic.BetaToolRunnerParams` second, with model, token limit and messages nested in `BetaMessageNewParams`. It returns the Claude Go SDK's tool runner (beta), which executes tools and manages conversation state. Ranging over `runner.All(ctx)` yields a message and an error, and `err` is checked on every pass.

```go
// getWeather and calculateSum come from toolrunner.NewBetaToolFromJSONSchema.
runner := client.Beta.Messages.NewToolRunner(
	[]anthropic.BetaTool{getWeather, calculateSum},
	anthropic.BetaToolRunnerParams{
		BetaMessageNewParams: anthropic.BetaMessageNewParams{
			Model:     anthropic.ModelClaudeOpus5_6,
			MaxTokens: 1024,
			Messages: []anthropic.BetaMessageParam{
				anthropic.NewBetaUserMessage(anthropic.NewBetaTextBlock("What's 9 + 33?")),
			},
		},
	},
)

for message, err := range runner.All(ctx) {
	if err != nil {
		log.Fatal(err)
	}
	fmt.Println(message)
}
```